**Screenshots and safety checks when Claude browses in Cowork**

Anthropic can retain a copy of a screenshot when Claude browses websites in Cowork on a Team or Enterprise plan. The reason is that automated safety checks run on most actions, can view the most recent screenshot, and may have it stored with the record of the check. High-risk sites are handled by a blocklist. Choosing one browser over the other doesn't change these protections, which are identical in Claude in Chrome and in the desktop app's built-in browser.